For working with scripts in the Affinity by Canva desktop app, Claude has four tools: `save_script_to_library`, `read_library_script`, `list_library_scripts` and `execute_script`. For rendering it has another two, named `render_selection` and `render_spread`. These six account for more than half of the eleven tools that the Claude marketplace lists for the Affinity MCP server, which connects Claude to Affinity.